**Installation settings as a way to withhold a plugin**

Installation settings in the Claude Enterprise Plugins API can withhold an organization-owned plugin reversibly, unlike a delete.

1. Set the organization-wide setting to `not_available`. Removing that setting later puts the plugin back on its marketplace's default.
2. Call `GET /v1/organizations/plugins/{plugin_id}/installation_settings`, then remove each group setting it lists or set it to `not_available`, since a group's setting overrides the organization-wide value for its members.

Issue the writes one at a time, never in parallel. A plugin already in a Claude Tag Bundle keeps loading there despite these steps.